**The Where you're logged in list and background-enrolled browsers**

**Where you're logged in** is a list in Claude account settings at claude.ai/settings/account. It is the place to end access for a browser that enrolled for Trusted Devices in the background. A browser whose sign-in is tied to a key on the computer through Device Bound Session Credentials (DBSC) can enroll that way for Claude Code Remote Control. Such a browser might not appear in the member's **Trusted devices** list, and it might not trigger an enrollment email. Logging the browser out from **Where you're logged in** ends its access.